Two kinds of line in a subagent's prompt are thrown away during a fold: persona, tone and greetings, because the voice belongs to the main system prompt, and leftovers written for an older model, such as shouting, "think step by step" or reminders to use tools. Three kinds survive. How-to procedure and domain knowledge become the skill body, hard limits are enforced inside a tool, and facts move to a skill reference file, or to a lookup tool when they are large or change often. This five-way, line-by-line sort comes from the fold step of Anthropic's single-agent-loop-kit.